**We're moving campaigns from Google Ads into Microsoft Advertising. I gather PaidSync.ai's import skill only reviews things once the import has finished?**

It does more than that. The `microsoft-google-import-check` skill in the Microsoft Ads Skills by PaidSync.ai plugin both plans and checks a Google Ads import into Microsoft Advertising. One part of its job is working out what comes over under the options you choose, which covers goals, audiences, account negatives and URL settings. The other part is identifying which settings you should recheck after the import is done. You can therefore use it while deciding on import options as well as when reviewing the result.